**Report desktop usage to this organization** is the switch that turns on usage analytics for a Claude Desktop third-party (Desktop 3P) deployment. It is found under **Organization settings > Desktop 3P > Telemetry & updates**, and an Owner or Primary Owner turns it on. A Claude Desktop app that is already running begins reporting at its next configuration check, which happens every 10 minutes by default. HIPAA-ready organizations and those with customer-managed encryption keys can't turn usage analytics on.